**Three ways to configure the Legal Clinic plugin, compared**

The Legal Clinic plugin in the Claude marketplace covers a clinic's semester from setup and student onboarding through structured intake, deadline tracking with malpractice-aware caution, and the handoff of cases at semester end. Its listing states that it is built within ABA Formal Op. 512. Three of its skills shape how the clinic is configured, and each has a different job.

| Skill | Purpose | What it covers |
|---|---|---|
| cold-start-interview | The professor's one-time clinic setup | Practice areas, jurisdiction, supervision style, handbook/rules upload |
| customize | Guided change to one part of the legal clinic profile | Clinic profile, jurisdiction, supervision style, practice-area templates, among others |
| build-guide | Helps a clinic supervisor author a practice-area guide | Intake questions, pedagogy posture, review gates, cross-plugin checks, among others |

The cold-start-interview skill writes a CLAUDE.md file. During the interview the professor chooses a supervision style from three options: formal review queue, configurable flags, or lighter-touch.

Later adjustments go through customize. A clinic that wants to change a single item, such as its jurisdiction or its supervision style, can do so without sitting through the whole cold-start interview again.

The guide produced with build-guide is written for a practice area, and it configures how the student-facing skills behave. One of its settings is the pedagogy posture, which has three values: assist, guide and teach. Supervision style and pedagogy posture are therefore separate settings that appear in different skills, with supervision style handled in cold-start-interview and customize, and pedagogy posture in build-guide.